Every box on an eval checklist can be ticked while something is still wrong with the data. Certain flaws in the cases of a Claude API eval surface only when a person reads the raw items, and a handful of cases is enough to make the effort useful. For that reason a case-set audit recommends human review of raw cases: whoever owns or uses the eval reads a few of them directly, in addition to running the listed checks.